To reach project tracking tools, the Enterprise Search plugin in the anthropics/knowledge-work-plugins repository includes two servers: one for Atlassian (Jira/Confluence) and one for Asana. Linear and monday.com are not among the included servers but are listed as other options. Whichever product is connected, plugin files refer to it through the project tracker placeholder, `~~project tracker`.